**Who owns Claude Code inside an engineering organization**

Anthropic's article "How Claude Code works in large codebases," dated May 14, 2026, treats ownership as part of a successful deployment. According to the article, the teams that manage Claude Code tooling and adoption tend to sit under developer experience or developer productivity. That function is typically the one responsible for onboarding new engineers and building developer tooling.

A more specialized position is emerging in several organizations. Anthropic calls it the agent manager, a hybrid PM/engineer function dedicated to managing the Claude Code ecosystem.

Some organizations have no dedicated team for this work. For them, Anthropic describes the minimum viable version as a DRI, meaning one person with ownership over the Claude Code configuration. The DRI has the authority to make calls on four things: settings, permissions policy, the plugin marketplace and CLAUDE.md conventions. A CLAUDE.md file is a context file that Claude reads automatically, and a plugin is a bundle of skills, hooks and MCP configurations. Keeping all four areas current is also the DRI's responsibility.

The reason for naming an owner lies in how adoption spreads. Anthropic's view is that bottoms-up adoption generates enthusiasm but can fragment without someone to centralize what works. An individual or a team has to assemble the right Claude Code conventions and evangelize them. The article gives two examples of such conventions: a standardized CLAUDE.md hierarchy, and a curated set of skills and plugins, where skills are packaged instructions for specific task types. Anthropic warns that without this work, knowledge will stay tribal and adoption will plateau.